`voyage-code-4` serves code retrieval and agentic coding applications, and it is the embedding model Voyage AI recommends for that domain. By default each vector holds 1024 floating-point numbers. The model supports multiple output dimensions, so its vectors are Matryoshka embeddings, meaning coarse-to-fine representations inside one vector that can be shortened. In Python with the `voyageai` package:

```python
import voyageai

vo = voyageai.Client()
embd = vo.embed(["def add(a, b): return a + b"], model="voyage-code-4", input_type="document").embeddings
# embd[0] contains 1024 floating-point numbers
```